# Managed MCP Servers in Third-Party Claude Desktop: Four Changes from July 2026

Administrators of third-party (3P) Claude Desktop deployments can define MCP (Model Context Protocol) servers for their users through the `managedMcpServers` setting. Three releases in July 2026 changed how those servers start, what environment they receive, which tools are pre-approved, and how tool definitions reach the model.

**Startup.** A local server that communicates over standard input and output is called a stdio server. Version 1.19367.0 (2026-07-07) gave managed stdio servers a `startupTimeoutSec` option and lifted the default startup timeout from 10 seconds to 120. The longer wait fixed connections that failed when a launch command such as `uvx` or `npx` downloaded packages on its first run.

**Environment.** Version 1.21459.0 (2026-07-14) introduced two subfields, `envHelper` and `envHelperTtlSec`. With them, a managed stdio server could take its environment variables from a helper executable that the administrator provides.

**Tool policy.** Keys in a managed `toolPolicy` gained `*` wildcard matching in version 1.20186.0 (2026-07-09). A partial pattern such as `"outlook_*"` began to take effect even in configurations written earlier, and an `allow` wildcard pre-approved each tool it matched. Exact keys and the lone `"*"` key kept their previous behavior.

**Context use.** Every tool has a schema, and placing all schemas in context at the start can crowd the context window when many tools are configured. The `toolSearchEnabled` key, added in version 1.21459.0, made Code and Cowork sessions fetch MCP tool schemas on demand when it is enabled. It works only with an inference endpoint that forwards `anthropic-beta` request headers.